**Does code written against `client.beta.files` need rewriting?**

Existing Python code that reaches the Files API through the older `client.beta.files` namespace keeps working, the Claude Skills Cookbook says. The cookbook's own examples drop the `beta` segment, because it reports that the Files API reached GA (general availability) in the Anthropic SDK 2.x. For downloading, inspecting, listing and deleting files that Skills create, the namespace the cookbook uses is `client.files`.

```python
files = client.files.list()
```